**Stricter, looser, equal or sufficient**

An organization's value for a security control can be tighter than the recommendation, more relaxed than it, identical to it, or simply enough to meet it. The Claude Compliance API names these outcomes in a control's `status` when you call `GET /v1/compliance/organizations/{organization_id}/security_posture`. A stricter value yields `exceeds_baseline`, and a looser one yields `review`. A value equal to the recommended value yields `matches_profile`, while one that meets the recommended value yields `passed`.